A freelance marketer runs promotions for a bike shop. He often starts a campaign under a working title, gives it a proper name later and revises it along the way. He wants to know whether an app he is considering for Claude has tools for those steps.

The Constant Contact app for Claude includes three email campaign tools that bear on his routine:

```
createEmailCampaignUsingPOST
renameEmailCampaignUsingPATCH
updateEmailCampaignActivityUsingPUT
```

Going by their names, createEmailCampaignUsingPOST creates an email campaign, renameEmailCampaignUsingPATCH renames one, and updateEmailCampaignActivityUsingPUT updates an email campaign activity. They are the last three of the 14 tools on the app's listing in the Claude marketplace. To send one of the shop's emails, he connects or creates a Constant Contact account and imports the email.